`design_project_unpublished` is the Compliance API activity type recording that a Claude Design template or design system was unpublished. Unpublishing removes the item from its organization's shared gallery. The activity, returned by `GET /v1/compliance/activities`, names the affected project in the string field `design_project_id`. An excerpt with other fields omitted:

```json
{
  "type": "design_project_unpublished",
  "design_project_id": "design_proj_01HX..."
}
```